A developer who wants Claude to discover tools on demand in batch jobs can do so, since Message Batches API requests may include the tool search tool. Ordinary Messages API calls to `/v1/messages` support it as well. An application built on Managed Agents is the exception on Claude Platform: tool search, the server-side feature that loads tool definitions after Claude searches for them, is not available there.